Kwame's team is moving its property-management agent to a newer model. He wonders whether all the skills written for the previous one still add anything, or whether some are now dead weight.

Anthropic's single-agent-loop-kit handles this in Step 5, Upkeep. For each skill, a team keeps the with and without test from step 3 of the kit, which checks the agent with the skill and without it. The test is not thrown away once the skill is in place. It is rerun at every model upgrade, and skills that the model no longer needs are retired. So Kwame's task is to run that test again for every skill in the library on the new model, then retire the ones that it shows the model can do without.